**`inference_geos[]` in the Claude Enterprise cost report**

`inference_geos[]` restricts `GET /v1/organizations/analytics/cost_report` to specific inference regions. The endpoint is the Claude API's legacy cost report, available on a Claude Enterprise plan with an API key that has the `read:analytics` scope. The filter takes three values: `global`, `us` and `not_available`. The value `not_available` matches rows where the region is unset. A per-region breakdown is requested with `group_by[]=inference_geo`.

```
GET /v1/organizations/analytics/cost_report?starting_at=2026-03-01T00:00:00Z&inference_geos[]=us
```